Exit status `1` from `axt-verify` signals a verification failure in the Access Transparency transparency log (beta). Treat it as a security finding and not as a transient error: preserve the state file and the output, then report to your Anthropic account representative or Anthropic support. One cause should be excluded first. If all new events fail because their inclusion proofs do not reproduce the signed root hash, your release may not rebuild the log's newest leaf version. Status `0` means nothing failed; not-logged events, and pending events in `run`, are only reported.